A newly hired analyst is asked to explain which of the firm's investment vehicles owns which, and by how much. The records are in Juniper Square, but he needs a picture he can follow.

The entity-org-chart skill in the Juniper Square plugin for Claude builds an investment-entity org chart for a Juniper Square workspace. The chart is drawn as boxes and lines, with ownership marked on every link, and it is published as a Claude artifact. When the question is what a single fund holds, entity-org-chart offers a second output: a roll-up table of every position the fund owns. The analyst can ask for the chart to see how the entities connect, or for the table when his manager wants a list of one fund's positions.